# Comparison: Uploading a Risk Document or Answering Questions in Pillar 1

The litigation-legal plugin in anthropics/claude-for-legal learns a company's approach to risk in Pillar 1 (Risk calibration) of the in-house path of its `/cold-start-interview` skill. There are two routes through the pillar, depending on whether the counsel has a document to share.

| | Document shared | No document |
|---|---|---|
| Starting point | A risk-calibration memo, reserve-policy document or outside-counsel billing-guidelines doc, pasted or given as file paths | The user says 'no' |
| What Claude is told to do | Extract the severity bands, materiality thresholds and authority ladder | Walk the pillar question by question |
| Questions asked | Only about gaps | Risk appetite, severity × likelihood, materiality thresholds, settlement authority, plain-English escalation, insurance profile |

The first route applies the in-house path's "templates-first" rule, under which an uploaded exemplar is read and the full structure isn't walked from scratch.

On the second route, the opening question asks for one sentence on how the company approaches litigation. That risk appetite answer feeds `/matter-briefing` and `/portfolio-status`, setting how conservative or aggressive each matter briefing is when it calls a matter's risk tier. Next comes a default 3×3 for severity × likelihood, with likelihood bands and with severity bands that have dollar and non-dollar triggers. Counsel with no articulated framework can sketch one on the spot or leave the default. The pillar ends with an offer, for anyone who didn't upload a risk-calibration memo, to write up the risk calibration and authority ladder as a standalone memo.

Uploads matter beyond this pillar. Across the interview the target is ten to twenty seed documents, such as board memos, reserve memos, hold templates, demand letters and a sample risk memo. Fewer than ten brings a LIMITED DATA flag in the practice profile's footer, meaning that skills run but produce thinner outputs from weaker patterns.